A campaign built from market trends, an interactive prototype built from uploaded product specifications, and a connected codebase checked for errors and optimizations: Anthropic offered these outcomes for marketers, product managers and engineers respectively. Its claim was that Claude can carry a team's initiative end to end, from idea to work output. What makes this possible, Anthropic said when announcing Claude Enterprise on September 10, 2024, is pairing expanded context windows with Claude's Projects and Artifacts features.